Having no parent organization puts a Claude Console organization outside every Claude Enterprise tenant, and it also settles which credential that organization uses with the Compliance API: Admin API keys. Such an organization is called a standalone Claude Console organization. It differs from a Claude Console organization that is linked to a parent, which belongs to that parent's Claude Enterprise tenant.